**Giving Claude Code access to one outside folder while a block is on**

Suppose Claude Code's file tools refuse a folder outside your project because `permissions.blockReadsOutsideWorkingDirectories` or `permissions.blockWritesOutsideWorkingDirectories` is set to `true`. Writing an allow rule won't open it, since both blocks hold against every allow rule. The way through is to make that folder a working directory. Mid-session, type `/add-dir` followed by the folder's path. When launching, pass the path with the `--add-dir` flag. For an entry in a settings file, list the folder under `additionalDirectories` in your user settings or in the managed settings your organization deploys.